**I have `DISABLE_AUTOUPDATER` set and auto-update off for my marketplace. Doesn't that mean Claude Code will install plugins from a stale catalog?**

Not if you name the marketplace. Claude Code looks plugins up in its local copy of the marketplace catalog. When you install as `name@marketplace`, with `/plugin install` in a session or `claude plugin install` in your shell, it refreshes that marketplace before the lookup. Neither the marketplace's auto-update setting nor `DISABLE_AUTOUPDATER` affects this refresh. If the refresh fails, the install continues from the cached catalog and `claude plugin install` reports `marketplace not refreshed`. A few conditions skip the refresh, including a refresh within the last 30 seconds or `CLAUDE_CODE_DISABLE_NONESSENTIAL_TRAFFIC` being set.